A regional ad reviewer needs one check to run only for gambling ads in one state. Her team's script mixes location, category and the actual problem into a single long condition, and nobody can tell whether a pass meant "fine" or "didn't apply."

The rule language in the Claude Cookbook guide "Content policy enforcement with Claude" separates these. `scope` says where and for whom a rule applies, and `when` says what is wrong. `scope` reads both placement context, facts her platform passes in, and fields extracted from the content. `when` reads extracted fields only. From the guide's synthetic example:

```json
"scope": {"all": [
  {"field": "state", "op": "eq", "value": "NJ"},
  {"field": "ad_category", "op": "eq", "value": "gambling"}
]},
"when": {"not": {"field": "disclaimer_text", "op": "regex", "value": "1-800-GAMBLER"}}
```

Here `state` comes from context and `ad_category` from extraction. A test on context such as `state` belongs in `scope`.